Someone in a community chat shares a zip file that supposedly makes Claude excellent at optimizing delivery routes. An operations engineer at a bike courier company would never run an unknown installer on a production server, yet this feels harmless: it looks like a folder of text.

The zip contains an Agent Skill, and Skills from untrusted sources should never be deployed without a full audit. A malicious Skill can direct Claude to run arbitrary code, access sensitive files, or transmit data externally.

The engineer's instinct about installers is the right standard, because Skill installation calls for the same rigor as installing software on production systems. In practice that means completing the enterprise review checklist first: reading `SKILL.md` and every other file, running scripts in a sandbox, and checking for adversarial instructions, network calls, hardcoded credentials and data exfiltration patterns.